**Our saved checkpoint no longer checks out against the current Access Transparency log. Can I drop it, take the latest one, and carry on?**

Don't handle it as a routine reset. When the transparency log (beta, Compliance API) can no longer prove that it extends a checkpoint it once signed for you, verification has failed. Treat it as a verification failure, not a usage error.

A checkpoint is a signed commitment to every entry so far, and a consistency proof shows that the current log still contains those entries, unchanged and in order. Holding the old checkpoint is how removal or rewriting gets noticed, and the API never serves historical checkpoints, so you could not fetch it again. Adopting the latest checkpoint directly is the rule for a held checkpoint of tree size 0.